The server certificate of an MCP tunnel in Claude Enterprise identifies your proxy, which connects to your MCP servers, to Anthropic. When the setup component of the tunnel stack creates it, the certificate has a lifetime of 90 days. Who arranges renewal depends on the deployment method. In a Helm deployment the chart schedules renewal, and in a Docker Compose deployment you schedule renewal yourself.